**Q: I'm building a command menu with the TypeScript Agent SDK and want to mark Claude Code's own commands. Can I check for `builtin === false` to find the custom ones?**

Check for absence instead. Each available command is described by `SlashCommand`:

```typescript
type SlashCommand = {
  name: string;
  description: string;
  argumentHint: string;
  aliases?: string[];
  builtin?: boolean;
};
```

`builtin` is `true` when the command belongs to Claude Code itself and typing `/name` runs it. The field is absent when a user, project, plugin or MCP server defines the command. It is also absent for a bundled command that one of those replaces by name. `builtin` requires Agent SDK v0.3.277 or later. For the menu text, `name`, `description` and `argumentHint` are always present, and `aliases` is optional.